`ant auth login --profile research` makes `research` the active profile, so an Anthropic Terraform provider block without a `profile` argument also starts using it. The exception is an environment variable that comes earlier in the credential lookup order, such as `ANTHROPIC_API_KEY`. If the research profile belongs to a different organization than that block's `organization_id`, the provider stops with an error before any plan or apply. Switch back with:

```bash
ant profile activate default
```